# Exercise: timestamps and renewal for a Managed Agents grant

Workload authorization grants (beta, available by request) are JWTs that Anthropic signs so that an agent in Claude Managed Agents can exchange one for an access token at your OAuth authorization server. Consider these time claims from a sample grant:

```json
{
  "iat": 1796745600,
  "nbf": 1796745585,
  "exp": 1796745645
}
```

After all checks pass, the server replies:

```json
{
  "access_token": "eyJhbGciOiJSUzI1NiIs...",
  "token_type": "Bearer",
  "expires_in": 300,
  "scope": "tickets:read"
}
```

**Questions**

1. How long after issue does the grant expire, and could it last longer?
2. Where does `nbf` fall relative to `iat`?
3. Does the time check pass at 1796745620? At 1796745700?
4. Which response field enables renewal, and how does renewal happen?
5. Is a refresh token missing from the reply?

**Answers**

1. Subtracting `iat` from `exp` gives 45 seconds. That is the ceiling: a grant expires no more than 45 seconds after it's issued.
2. The not-before time is 15 seconds earlier than the issue time in this sample.
3. The current time must lie between `nbf` and `exp`. The first moment is inside that range. The second is 55 seconds past `exp`, so the check fails.
4. The field is `expires_in`, which you should always include so that Anthropic can renew the token ahead of its expiry. Anthropic renews by signing a new grant.
5. No. The reply is complete with `access_token`, `token_type`, `expires_in` and `scope`. Your server shouldn't issue a refresh token for this flow.